**Reply to a product manager: can we count who customizes Claude?**

You asked whether the Compliance API can give us the share of staff who saved instructions for Claude. It gives a lower bound among current members, and here is why.

The data would come from `GET /v1/compliance/organizations/{org_uuid}/user_preferences`. The endpoint is in beta and works only for Claude Enterprise organizations. It covers people who are members of that organization now.

Two settings are returned. `conversation_preferences` is **Instructions for Claude** from claude.ai, and `cowork_global_instructions` is **Global instructions** from Cowork. Both belong to the person's account. A colleague in two of our Enterprise organizations yields the same text under each, so I would deduplicate on `user.id` before counting.

A bare request returns the first page of members who filled in at least one of the two. One is enough, so rows like this are normal:

```json
{
  "user": {
    "id": "user_01WxYzAbCdEfGhJkMnPqRsTu",
    "email_address": "priya@example.com"
  },
  "conversation_preferences": "Keep answers brief and cite sources.",
  "cowork_global_instructions": null
}
```

The gap comes from withholding. After certain domain-claim outcomes or personal-data moves, the endpoint treats a member as having no instructions, and anything that member saves afterward stays hidden too. Such people drop out of the default list. With `include_unset=true` they show up with `null` in both fields, exactly like a member who saved nothing.

The response carries no marker that separates those two cases. We can report "at least N members have saved instructions". We cannot report that everyone else has none, since an absent member or a `null` value does not prove it.